A developer who reaches Claude through Amazon Bedrock and wants to include search results in a request can use search result content blocks. No beta opt-in is involved on that platform: Anthropic announced on November 21, 2025 that Bedrock offers these blocks with no beta header required.